**`deleteMeeting` in the Zoom plugin's meeting-lifecycle example**

`deleteMeeting(accessToken, meetingId, options = {})` is the Node.js function that removes a Zoom meeting in the rest-api skill of the partner-built Zoom plugin (anthropics/knowledge-work-plugins). It sends a DELETE request to `https://api.zoom.us/v2/meetings/{meetingId}` with the access token as a Bearer token. According to the example, Zoom answers a successful DELETE with 204 No Content, so the function reports success by comparing the status code:

```javascript
// DELETE returns 204 No Content on success
return response.status === 204;
```